**Turning a weekly routine into instructions**

Every Monday, Ravi, an engineering program manager, rebuilds the same status presentation and rechecks each figure. He wants Claude to repeat the routine but does not know how to write it up formally.

He doesn't need to. A skill is a saved set of instructions for one kind of work, and Claude writes it from a process described in conversation. For artifacts, the decks and docs Claude builds beside a chat, the description should say where the notes or numbers come from, the kind of artifact wanted, who reads it, and what to check before sending. Ravi could write, naming his connected tool:

"Make a skill for my Monday status deck. Pull last week's updates from [the tool], make a five-slide Claude Slides deck for the team leads, and check each number against its source before you finish."